Document Templates in the applying-brand-guidelines skill's REFERENCE.md, from Anthropic's claude-cookbooks repository, supplies three placeholder layouts for the fictional Acme Corporation. The email signature holds name, title, company and tagline, phone, email and website:

```
[Name]
[Title]
Acme Corporation | Innovation Through Excellence
[Phone] | [Email]
www.acmecorp.example
```

The slide footer combines a copyright line, the word "Confidential" and a page number. The report header holds the logo, the document title and "Page [X] of [Y]".